Hal maintains a shared library whose default branch is open to direct pushes, while `release` has a classic branch protection rule. Pull requests into `release` get reviews that follow none of his team's written instructions, not even those at the repository root.

This combination is one where Code Review can't confirm the protection settings: an unprotected default branch with a base branch that has only a classic rule. Whenever Code Review can't confirm the settings, it reads no `REVIEW.md` at all, from any branch.

Hal has two ways out. He can protect the default branch with a classic rule or a qualifying ruleset, so that Code Review reads that branch's copy. Or he can add a qualifying ruleset to `release`, for example one with **Restrict updates**, so that Code Review reads the copy on `release`. A classic rule counts only on the default branch.